**Do I really have to add a marketplace first and then install the plugin as two separate steps in Claude Code? I've always done it that way.**

One command covers both on Claude Code v2.1.275 or later. In an interactive terminal session, pass the marketplace's source, meaning the location it's added from, alongside the plugin:

```text
/plugin install <plugin> --marketplace <source>
```

Claude Code first adds the marketplace at `<source>`, skipping that step when you already have it. It then either installs the plugin or opens its details. The short alias `i` can stand in for `install` here.